An administrator who wants a record of the files that a Claude Desktop SSH remote session reads or writes should audit at the host level, and on Linux `auditd` is one tool for that. Relying on SFTP falls short for two reasons: the Claude Code engine works on the host's files directly, and Claude Desktop can list and read them without going through SFTP. Some files therefore never appear in the SFTP log, and adding the read-only option `-R` to `Subsystem sftp` in `sshd_config` doesn't restrict everything the session can access.